An ERP administrator is asked to let a new tool join production data to the item master, and her first question is whether it could alter live records. For the `data-consolidate` skill in Anthropic's Claude for Manufacturing plugin, the answer is no. The skill writes nothing back to any system of record. It reads, joins, and hands back files.

It reads the ERP (Oracle NetSuite or Infor M3), a maintenance system connector and the Microsoft 365 export folder when they are connected. In Step 8 of its workflow it emits two outputs: the consolidated dataset, which is a workbook, and the data quality report, which is an HTML page. Key corrections that a user approves therefore affect the dataset it hands back, not the ERP or the maintenance system.